`ZoomVideoSDKSubscribeFailReason` is the type that tells the `onVideoCanvasSubscribeFail` callback why a canvas video subscription failed. The Windows rendering example in the Zoom plugin's Video SDK skill lists seven codes for it, numbered from 0 to 6:

| Code | Reason |
|---|---|
| 0 | None |
| 1 | HasSubscribe1080POr720P |
| 2 | HasSubscribeTwo720P |
| 3 | HasSubscribeExceededLimit |
| 4 | HasSubscribeTwoShare |
| 5 | HasSubscribeVideo1080POr720PAndOneShare |
| 6 | TooFrequentCall |